Searching her repository index for "differential testing" gives Hana nothing useful. The code fragment she wants does exactly that, but those words never appear in its lines. She has started pasting hand-written tags above fragments to make them findable.

Contextual BM25, from the Claude Cookbook contextual retrieval guide (published September 13, 2024), removes the need for manual tags. BM25 is a keyword ranking function. The contextual variant searches two fields: the raw chunk content and the contextual description that Claude generated for that chunk. A keyword can therefore match in either the original text or the explanatory context. The guide's Python code queries both fields in Elasticsearch:

```python
response = self.es_client.search(
    index=self.index_name,
    query={
        "multi_match": {
            "query": query,
            "fields": ["content", "contextualized_content"],
        }
    },
    size=k,
)
```

If the generated description of Hana's fragment mentions differential testing, her query can match it there.